**Q: Who's allowed to change Claude in Academy, how do they do it, and is the change logged anywhere?**

Owners and Primary Owners can change Claude in Academy, the Team and Enterprise setting that controls Claude's availability in Claude Academy, at any time. Find Claude in Academy and click its toggle. To keep it off, click "Keep disabled" before December 10, 2026, the date it turns on by default for organizations that haven't made a choice (organizations using customer-managed encryption keys and K-12 organizations with FERPA protections stay off until an Owner or Primary Owner enables it). To turn it on sooner, click "Enable now."

Changes to this setting are recorded by the Compliance API. In organizations with a HIPAA-ready configuration, the toggle is locked.